A freelance media buyer wants to look up competitors' ads and make a few AI images from her terminal, and she wonders whether a tool she found had those basics from the start. The tool is @quickdesign/cli, the command-line interface for QuickDesign, and its README roadmap marks v0.1 as complete. That first release covered authentication (browser OAuth, with token fallbacks), the `spy` command for querying the competitor ad library, the `image` command for generating AI images, and a Claude Code skill. A skill here is a bundle of a `SKILL.md` file and reference docs that lets Claude Code call `quickdesign …` on the user's behalf. After installing and running the one-time setup, she can try a brand search:

```bash
npm install -g @quickdesign/cli
quickdesign init
quickdesign spy brands --search anything --limit 3 --human
```